Marcus volunteers as the technical lead for a community theatre and has written a small bot that posts rehearsal reminders in Zoom Team Chat. He is about to put it on a live server whose address begins with `http://`, and he wonders whether the unencrypted address will do for such a small project.

It will not. The Team Chat troubleshooting guide in the partner-built Zoom plugin for Claude, kept in the anthropics/knowledge-work-plugins repository, states: "Production MUST use HTTPS". The reason it gives is that "Zoom rejects HTTP endpoints".

Marcus therefore needs to serve the production app over HTTPS before going live. The guide counts HTTP in place of HTTPS among the common causes of an app that works locally but not in production, alongside unset environment variables, port binding issues and loading the wrong `.env` file.